Cowork lets Claude open websites in a browser built into the desktop app or in a member's own Chrome. Users should limit that browser access, and Claude's web access generally, to trusted sources. Internet access is one reason Cowork has unique risks, including prompt injection, where content Claude reads contains instructions designed to redirect it. Anthropic's safety measures leave that risk non-zero. The guidance is for Team and Enterprise plans on which Chat and Cowork are still separate options.